**Pairing a tool's description with its C# implementation**

A tool that the Claude C# SDK can execute automatically needs two parts: a description of the tool and the code to run when Claude calls it. The beta tool runner, which manages the loop of tool calls and results, keeps both in one object. The descriptive part is a `BetaTool` assigned to `Definition`, and the executable part is the `Run` delegate. The object that joins them under a `Name` is `BetaRunnableTool`. Here `calculate_sum` names both the outer object and the inner definition.

```csharp
using System.Text.Json;
using Anthropic.Helpers.Beta;
using Anthropic.Models.Beta.Messages;
using InputSchema = Anthropic.Models.Beta.Messages.InputSchema;

var calculateSumTool = new BetaRunnableTool
{
    Name = "calculate_sum",
    Definition = new BetaTool
    {
        Name = "calculate_sum",
        Description = "Add two numbers together.",
        InputSchema = new InputSchema
        {
            Properties = new Dictionary<string, JsonElement>
            {
                ["a"] = JsonSerializer.SerializeToElement(new { type = "number" }),
                ["b"] = JsonSerializer.SerializeToElement(new { type = "number" }),
            },
            Required = ["a", "b"],
        },
    },
    Run = (toolUse, _) =>
    {
        var a = toolUse.Input["a"].GetDouble();
        var b = toolUse.Input["b"].GetDouble();
        return Task.FromResult<BetaToolResultBlockParamContent>($"{a + b}");
    },
};
```